A "Make this happen" button is a feature a person can ask Claude to add to each saved card in a bucket list app it has built. Clicking the button shows a ready-to-use prompt that the user copies into a new Claude chat. The prompt comes pre-filled with the experience name and the user's description, and it asks Claude for help researching how to accomplish the experience.